Claude Tag, not Claude, makes the call that trades a signed JSON Web Token for an access token, so the token endpoint's host needs no entry on an `oauth2_jwt_bearer` credential. The reply to that call can add a requirement, though. If it includes an `instance_url`, which Salesforce returns, only that URL's host receives the access token. Put that host in `allowed_hosts` with the Claude Tag API (beta, Claude Enterprise organizations only); otherwise the token reaches no request at all.